A linked cloud account is an AWS account, Google Cloud project, or Azure subscription that you have identified and verified in Anthropic's Verification Portal. Its link has no self-service undo. Ending the link, or transferring the account from one Anthropic organization to another, is handled by your Anthropic account team or by Anthropic support, so contact either of them with the request.